A network engineer at an old manufacturing company inherits an unusual layout: the internal network is numbered with addresses that look public. The company's sign-in gateway for Claude Code lives on one of them, and developers report that they can't reach it when logging in.

Claude Code has a setting for this arrangement. `gatewayInternalNetworks` lets `/login`, the sign-in command, reach a cloud gateway on public IPv4 space that the organization uses internally. Developers can't add it for themselves, because its scope is `Managed`: it goes only in the settings the organization deploys, not in `~/.claude/settings.json`, `.claude/settings.json`, or `.claude/settings.local.json`. The engineer asks the team that deploys managed settings to add `gatewayInternalNetworks`.